# Worked Example: Three MCP Server Instances and One Failure

This example traces the scaling and resilience arguments of SEP-2575, "Make MCP Stateless", a proposal for the Model Context Protocol (MCP) created on 2025-06-18. It assumes the stateful model described there, in which an initialization handshake creates session state. An operator runs instances A, B and C of one MCP server.

1. **Plain balancing.** The operator adds a simple stateless load balancer using L4/L7 round-robin. A client completes its handshake with A, so the session is coupled to A. The next request is routed to B, which lacks the correct session state. For this reason SEP-2575 concluded that such a balancer cannot be used, and it ranked load balancing as the most critical issue.
2. **Sticky sessions.** The operator now binds the client to A. Requests reach the state they need, but the proposal counted this among complex and fragile solutions. Infrastructure becomes more complicated, load may spread unevenly across A, B and C, and scaling horizontally is non-trivial.
3. **Failure.** Instance A goes down and the session state is lost with it. The client must detect the failure, reconnect, likely to B or C through the load balancer, and repeat the whole initialization handshake. Handling this adds complexity around "resumability".

SEP-2575 answered these problems by proposing stateless MCP as the default. It removed the state-establishing handshake from the design in favor of discrete, stateless alternatives, so that each request can be processed independently, server-side logic becomes simpler and deployments can be robust and scalable.

The proposal is Final and does not reflect later protocol changes, so the current MCP specification and its changelog are authoritative.